The Messages API supports Priority Tier, the legacy Claude API service tier that prioritizes requests over all others, on one condition: the calling organization must hold a Priority Tier commitment. A commitment specifies input and output tokens per minute, a duration, and a model version. Such commitments are no longer sold, so an organization that lacks one cannot buy access. Organizations with an existing commitment can keep using Priority Tier through the contract end date, and those that need guaranteed capacity are directed to contact Anthropic sales.